**`userPluginMarketplacesEnabled` and unprovisioned marketplaces in Claude Desktop on 3P**

`userPluginMarketplacesEnabled` set to `false` makes Claude Desktop on third-party (3P) hide every plugin marketplace that the organization didn't provision, and the app neither installs nor loads plugins from them. Marketplaces registered from a terminal are hidden too, including Anthropic's official marketplace, which the administrator must provision if users need it. Plugins already installed stay on the device and load again once the setting is lifted. The organization plugins directory and uploaded plugins are unaffected.